# HIPAA configurations for a Claude Enterprise organization

Organizations that handle protected health information (PHI) and have a Business Associate Agreement (BAA) with Anthropic can run Claude Code under the unified HIPAA configuration, an organization setting on Claude Enterprise plans. The setting covers chat, Claude Code (local mode), Cowork (local mode), unified Claude, Claude Code cloud sessions, scheduled tasks that run in the cloud, and Remote Control. It also restricts features within those products.

The label "(local mode)" marks a local session as opposed to a cloud session. Local sessions run in three places: Claude Code in the terminal, Claude Code in the Code tab of Claude Desktop, and Cowork in Claude Desktop.

Three of the included features need a second step. Cloud sessions, cloud scheduled tasks, and Remote Control are not switched on when the unified configuration is applied. The BAA covers each of them only once two conditions are both true: the unified configuration is in place, and an Owner has that feature turned on.

An organization may have one of two other arrangements in place of the unified configuration:

- **The earlier HIPAA configuration.** It applies to Claude Code (local mode) and Cowork (local mode). Cloud sessions, cloud scheduled tasks, and Remote Control aren't available under it.
- **HIPAA enabled for chat only.** Claude Code and Cowork have no HIPAA configuration applied to them.

An administrator should find out which of the three arrangements the organization has before planning any work with cloud sessions or Remote Control.